**Q: I've managed the tenant Config page in Claude for Government for a while, and now I'm handing an organization to a colleague. I assumed the organization version is a cut-down page with fewer options. Do I need to teach her a different screen?**

No, the organization version is not cut down. In the Claude for Government admin portal, the Config page works the same way at the tenant level and at the organization level, and both levels present the same list of settings. What you know from the tenant page carries over. The difference your colleague may notice is in what she can edit: settings marked **Locked by your tenant** can be changed only by a tenant administrator.